**Getting the Skills notebooks running**

Running Anthropic's notebooks on Claude Skills takes either the command `jupyter notebook` or VSCode with the Jupyter extension and the venv kernel chosen (Cmd+Shift+P, then "Python: Select Interpreter"). Before that, a developer needs an environment: `python -m venv venv` creates it, and `source venv/bin/activate` activates it, or `venv\Scripts\activate` on Windows. Dependencies come from `pip install -r requirements.txt`. The credential goes into a file named `.env`, copied from `.env.example` and edited to add `ANTHROPIC_API_KEY`. These steps prepare the Skills cookbook in anthropics/claude-cookbooks.